Grace, a support operations analyst, rewrote her agent's instructions on Monday. Her hand-started test followed the new wording, but Tuesday's scheduled report came out in the old style.

Version pinning in Claude Managed Agents explains the difference. Updating an agent writes a new agent version, and sessions started by hand use the latest one. A deployment, the bundle that starts sessions on a cron schedule, keeps the agent version it pinned when it was created. A prompt edit alone therefore never reaches scheduled runs.

The remedy is to call `deployments.update` with the bare agent ID, which means "latest version" and re-pins the deployment. In the Sentry triage quickstart from Anthropic's claude-quickstarts repository, `deploy.py` makes that call, and re-running `./agents/setup.sh` runs it when `.env` has a deployment ID.